**Upgrading from Claude Haiku 4.5 to Haiku 5.5 by changing only the model string. What changes about thinking?**

The default flips. Claude Haiku 4.5 (`claude-haiku-4-5-20251001`) doesn't think unless you set `thinking`, and its only mode is manual extended thinking (`type: "enabled"` with `budget_tokens`). Claude Haiku 5.5 (`claude-haiku-5-5`) uses adaptive thinking, where Claude decides when and how much to think, whenever the `thinking` parameter is missing.

To keep thinking off after the move, disable it explicitly at `high` effort or below:

```json
{
  "model": "claude-haiku-5-5",
  "thinking": {"type": "disabled"},
  "output_config": {"effort": "low"}
}
```

If your Haiku 4.5 requests set a thinking budget, drop it. The Claude API returns a 400 error for `type: enabled` with `budget_tokens` on Claude 4.7 and later models.